**Pregnancy follow-up in the clinical-trial-protocol skill**

The Step 4 subskill (`04-protocol-operations.md`) of the clinical-trial-protocol skill, in Anthropic's anthropics/life-sciences repository, has Claude draft protocol Section 8.3.9, Reporting of Pregnancy. The drafted text follows each reported pregnancy through delivery until its outcome is known: live birth, miscarriage, elective termination, ectopic pregnancy or stillbirth. An outcome report records that result along with complications and birth defects, if there are any. The study obtains information on the infant's health at birth only when the participant consents.